"No silent supplement" is a rule in the marketing-claims-review skill of Anthropic's claude-for-legal product-legal plugin. If the configured legal research tool returns few or no results for an applicable standard, Claude is to report what was found and stop, without filling the gap from web search or model knowledge unasked. It offers four options: broaden the search query, try a different research tool, search the web with results tagged `[web search — verify]`, or flag as unverified and stop. The stated reason is that a lawyer decides whether to accept lower-confidence sources.